**Q: My script lists all our Anthropic API keys with no filters, so I figured it covers admin keys too. A colleague says some are missing. Who's right?**

Your colleague. The Claude API's List API Keys endpoint (`GET /v1/organizations/api_keys`, beta organization reference) lists admin API keys only if you ask for them, and you ask through the `key_types[]` query parameter.

That filter selects keys by type and takes an array of `BetaAPIKeyType` values. The four accepted values are `"legacy_admin"`, `"legacy_workspace"`, `"service_account"` and `"user"`. An unfiltered request therefore isn't a complete inventory.

```bash
curl -G https://api.anthropic.com/v1/organizations/api_keys \
    --data-urlencode 'key_types[]=legacy_admin' \
    -H 'anthropic-version: 2026-10-21' \
    -H "Authorization: Bearer $ANTHROPIC_API_KEY"
```

Since the parameter is an array, it can carry more than one type when you want several kinds of key in the same listing.